"Which option do I turn on instead?" asks the developer of a spelling-and-grammar quiz site. The site marks free-text answers with Claude Sonnet 4.6 and lowers `temperature`, the sampling setting, so that marks stay steadier between students.

Claude API version `2026-10-21` has no such option. It returns a 400 error for `temperature`, `top_p` or `top_k`, and nothing else takes over their job. A request that relies on a non-default value has two paths:

1. Stop sending the parameter and accept the defaults, including a `temperature` of 1.0.
2. Keep that request on the older version by sending `anthropic-version: 2023-06-01`.

The second path affects SDK choice. The latest major versions of the Anthropic SDKs and the `ant` CLI send `2026-10-21` and no longer have the three parameters, whereas earlier versions sent `2023-06-01` with every request.